**Glossary: five kinds of Claude Tag Bundle, as the API sees them**

Claude Tag uses Bundles to hold instructions, repositories, plugins, credentials, and domain entries, which together are a Bundle's contents. The Claude Tag API (beta, for Claude Enterprise organizations only) can edit those contents only when the Bundle permits it and the organization isn't blocked by restricted changes. The terms below cover the Bundle side of that test.

**Bundle with supported attachments.** It is attached to channels, group direct messages, workspaces, or Slack defaults, meaning the **Slack** page of Claude Tag in claude.ai. These attachments leave its contents open to API edits.

**Bundle applied by a channel rule.** A channel rule applies a Bundle to channels by name. It doesn't stop API changes.

**Bundle with an unsupported attachment.** Most other attachments fall here, for example a project or a whole Enterprise Grid. The API lets you delete this Bundle's credentials and nothing else. Editing instructions, replacing plugins, or deleting a domain entry fails with `400` and `bundle_attachment_not_supported`. A Bundle target is the record of one Bundle attached to one Slack channel or workspace, and most unsupported attachments have none, so the target list may look perfectly ordinary.

**On-call Bundle.** When an on-call setup is made, claude.ai attaches this Bundle. The API lists and reads it but answers a content change with `400` and `bundle_on_call`.

**Bundle that Claude Tag manages.** Claude Tag keeps some Bundles for its own use, such as the one it creates for a channel, which people edit in claude.ai. The API leaves these out of its Bundle list and returns `404` for requests about them.